A project manager at a sporting goods chain is a month from starting an AI trial, and no two executives agree on what would count as success.

Anthropic's Enterprise AI Transformation Guide for Retail advises establishing concrete success metrics that stakeholders understand and accept before launching any pilot. It says they typically span these dimensions:

- Adoption: daily active users, feature utilization rates, session frequency across departments.
- Efficiency: time savings, inquiries handled per hour.
- Quality: such as accuracy in product information.
- Customer impact: conversion rate improvements, reduced cart abandonment, increased repeat purchase rates.
- Revenue and margin impact: sales lift from personalization, reduced markdowns, increased average order value, higher customer lifetime value.
- Satisfaction: Net Promoter Scores (NPS), task difficulty ratings, willingness to recommend tools to colleagues.

He would get the executives' agreement on specific metrics first and launch only afterward.